To get an auto-compact window below 200K in Claude Desktop's Code tab on Anthropic's API, a user whose own settings include a gateway address should turn to `/autocompact`. Since Claude Code 2.1.332 (November 25, 2026), the Code tab has disregarded a value under 200K placed beside that address in those settings. The variable that gets disregarded is `CLAUDE_CODE_AUTO_COMPACT_WINDOW`.